How much raw JSON you want from a Claude API response decides which Anthropic Go SDK call to make. Take `message`, a response struct from `client.Messages.New()`. A property missing from the struct, such as an undocumented one, is looked up in `ExtraFields` and read with `Raw()`. For a property the struct already has, `Raw()` is called on its `JSON` entry. Everything at once comes from `RawJSON()`. Each call yields a string.

```go
fmt.Println(message.JSON.ExtraFields["my_field"].Raw())
fmt.Println(message.JSON.ID.Raw())
fmt.Println(message.RawJSON())
```